**Does `$.process.run` throw when a command fails?**

*Claude Code mod, running git. Will a non-zero exit land in my `catch`?*

No. `$.process.run`, part of the mods API that hooks receive as `$`, resolves to `{ exitCode, stdout, stderr }` once the command exits, no matter the exit code, so check `exitCode` yourself. It rejects in two cases: the program can't start, or it's still running at the timeout, 30 seconds by default. That's why it still needs `try` and `catch`. It takes an argument list, and no shell is involved.

```javascript
try {
  const { exitCode, stdout, stderr } = await $.process.run(['git', 'status'])
  if (exitCode !== 0) $.ui.toast(stderr)
} catch (err) {
  // git couldn't start, or it timed out
}
```